**To shorten requests I drop the oldest entries from my Claude API history with `slice`. Sometimes an assistant reply ends up at index 0. Is that a problem?**

Yes. The first message in the Claude API `messages` array must have the role `user`, and that rule applies to a trimmed history just as it does to a new one. After cutting, move forward to the first `user` entry. With the TypeScript SDK (`@anthropic-ai/sdk`):

```typescript
function trim(history: Anthropic.MessageParam[]): Anthropic.MessageParam[] {
  const recent = history.slice(-20);
  const start = recent.findIndex((m) => m.role === "user");
  return start === -1 ? [] : recent.slice(start);
}
```

If the function returns an empty array, add the new `user` message before sending. Later positions are more flexible: consecutive messages with the same role are allowed, and the API combines them into a single turn.